**Timeline of an `agentpolicy stop`**

In the openshell-policy reference of anthropics/claude-quickstarts, Claude Managed Agents sessions run their tools in NVIDIA OpenShell sandboxes, and `agentpolicy stop` is the kill switch. It proceeds in this order.

**Before it starts.** The command needs a config and refuses to run with none. It should be the dispatcher's own config, the dispatcher being the host service that admits sessions and proves their sandboxes. A stop is one line in one ledger file, and a dispatcher reading a different ledger never sees it.

**First, the record.** The stop is written to the ledger, and the command prints which ledger that was. From this point the dispatcher's hook refuses every covered session, and the reviewer, the service that rules on agents' access proposals, decides nothing for them.

**Next, the sandboxes.** Each covered running sandbox has its network rules replaced with none and is stopped, which ends the worker and every tool it runs. In testing, the network rules took about eight seconds to take effect. A sandbox whose agent has killed its main process is deleted instead, since OpenShell 0.1.2 reports stopping one as a success while leaving it running.

**Then, the turn.** Each covered session is sent `user.interrupt`, which ends its turn.

**On failure.** A failed step does not block the rest. The command names what failed and exits non-zero. This holds for the record too: on a full disk the sandboxes are still halted, and the command warns in capitals that the dispatcher will keep serving those sessions until the stop can be written.

**Outside its reach.** Only sandboxes listed by this host's gateway are halted. Pollers on other hosts and the same agent's sessions on cloud environments carry on, and nothing is held at the Managed Agents API.